**Filtering plugins by user ID returned nothing at all. I expected a 404 if the ID was wrong, so does this person simply have no plugins?**

An empty result doesn't settle that. On `GET /v1/organizations/plugins` in the Claude Enterprise Plugins API, an `owner_user_id` or `marketplace_id` matching nothing in your organization produces an empty page, not an error, so recheck the ID, which is prefixed `user_`. Also look at your other filters. `owner_type` (`organization` or `user`), `owner_user_id`, `marketplace_id` and the `created_at` date filters are joined with AND, so any one of them can exclude everything. Departure isn't the cause: `owner_user_id` keeps finding a member's plugins after that member leaves the organization.